Why does a key made in claude.ai see only one organization of a Claude Enterprise tenant? A Compliance Access Key created on the API settings page there is a single-organization key, and its access was settled at creation. Reaching all the organizations beneath the parent, the organization that centralizes identity, SSO, and SCIM for the tenant, calls for a different key. That one is a parent-organization Compliance Access Key, and it comes from admin.claude.com under Centralized Management, not from the claude.ai page.